Should a session state which version of its agent it refers to, or just which agent? Claude Managed Agents accepts both in the Python SDK. After `client.beta.agents.create` hands back an agent, which is reusable and versioned, the code chooses how much of it to pass along. A bare ID is written `agent=agent.id`. To include the version, the argument becomes a dictionary, `agent={"type": "agent", "id": agent.id, "version": agent.version}`. Both forms fill the `agent` parameter of `client.beta.sessions.create`.